**Telling a declined request from a normal answer**

Response-handling code needs a branch for the case where Claude Fable 5.2 won't fulfil a request. Detect it by testing for `stop_reason: "refusal"`, then take the kind of refusal from `stop_details.category`. Applications on the Claude API or on Claude Models on Google Cloud (Anthropic managed) can also weigh a beta setting for refusal fallback, written `fallbacks: "default"`.